**Three ways TinyFish operates a browser, compared**

The Claude marketplace listing for the TinyFish plugin promises both a browser agent, which navigates sites, fills forms and extracts structured data, and a headless browser for full programmatic control. These sit alongside web search that the listing says answers in milliseconds and URL fetching that returns clean markdown. Three of the plugin's components put a browser to work, and they differ in what drives it and in the kind of task they suit.

| Component | What it does | Suited to |
|---|---|---|
| `tinyfish-automation` | Runs a goal-driven agent that acts on websites in a live cloud browser | Tasks that need a real browser to act on a site |
| `tinyfish-authenticated` | Automates websites the user is logged into | Tasks that need a signed-in session |
| `tinyfish-browser` | Creates a remote stealth Chrome session, controlled over CDP | Tasks that need browser control from code |

The default for browser automation and web automation is `tinyfish-automation`. An agent does the acting, and a goal directs it.

With `tinyfish-authenticated`, the distinguishing condition is the login. It relies on two TinyFish features, Browser Context Profiles and Vault credentials, and it is meant for places such as an authenticated website or an account portal.

In `tinyfish-browser`, code is in charge. The Chrome session is remote, and CDP is the connection over which it is controlled. The intended use is programmatic work such as writing or running scripts in Playwright, Puppeteer or Selenium.